List Versions covers the versions of one skill in the Claude Platform Skills API. It is a `GET` request to `/v1/skills/{id}/versions`, with the skill's ID filling `{id}`:

```
GET /v1/skills/skill_abc123/versions
```

The same path with `POST` is Create Version. List Versions differs from List Skills (`GET /v1/skills`), which lists skills, and from Get Version, which adds `/{version}` to retrieve only one version.